The CreateAgent request body in Claude Managed Agents (beta) has two required fields. `name` is a string of 1 to 256 characters, and `model` identifies the model, for example `"claude-opus-5-6"`. Among the optional fields, `description` accepts up to 2048 characters, and `system`, the system prompt, accepts up to 100,000 characters.

```json
{
  "name": "Release helper",
  "model": "claude-opus-5-6",
  "description": "Drafts release notes",
  "system": "You write concise release notes."
}
```